**Jumping from 0.16.0: any database checks beyond string syntax?**

*We're well behind, on self-hosted Claude Managed Agents 0.16.0 with Docker Compose. Our connection strings pass the formatting rules. Anything else in the database settings that could break the upgrade?*

Upgrades from 0.17.0 or earlier, yours included, have two more ways for the migration or the server to fail:

- **The migration connects through a pooler in transaction mode.** Give it a direct connection in `store.migrate_database_url` on Docker Compose. On Kubernetes, the setting is `migrate.database.url` in the server values file.
- **The strings reach different databases.** If you set `store.control_database_url` or `store.listen_database_url`, point it at the same database as `store.database_url`.